**Finding out which GitHub organizations are linked to Claude**

To check which GitHub organizations Claude Code, Claude Tag, and Claude Security are linked to, an administrator looks at one shared set of links made through the Claude GitHub App. On Team and Enterprise plans, that list appears under **Organization settings > Git providers** (claude.ai/admin-settings/source-control). Someone who holds neither the Owner role nor the Claude Ship Admin permission in the Claude organization can't open it.